A startup that wants teammates to get data answers in Slack could add Claude to #data-requests, #ask-revops and #metric-definitions, then connect Snowflake, BigQuery, Databricks, dbt, Metabase, GitHub and Notion. Each question would get its own thread, and recurring work would include triage of pipeline failures and new questions, readouts for launches and experiments, and a weekly readout before standup. This is the self-serve data example in Anthropic's Claude Tag guide for startups, which Michael Segner and Jacqueline Wibowo authored and which is dated November 13, 2026.